**My teammate says to unlink straight away when a scope-change exchange dies with a 5xx. Is that the right first move?**

Unlinking comes second, and only if needed. For Linked billing, the Claude Platform beta that bills Claude API requests to a customer's organization, recovery after such a failure goes in this order:

1. Send the customer to approve again, asking for the new scopes.
2. If that code exchange returns `invalid_grant`, unlink the customer and have them link again.

When the first step's exchange succeeds, store the connection ID and OAuth tokens and stop there. Act promptly, because the earlier connection might have ended during the failed exchange, and requests billed to this customer are refused until a new exchange succeeds.